After moving a board-game rules helper from Claude Sonnet 4.6 to Claude Sonnet 5.6 (`claude-sonnet-5-6`), a hobby developer has two questions about the prompt she wrote by trial and error. Is it well built in the first place? And is there anything particular to know about writing for the newer model?

Anthropic's Prompting best practices guide, in the Claude Platform docs, is the place for both. It contains general prompting guidance, and it also contains guidance that is specific to particular models. The developer can review her prompt against the general advice first and then look for model-specific advice that applies to the model she now calls. To try each revision, she can use the Claude Console at https://platform.claude.com/, where prompts are crafted and tested directly in the browser.